**`curl -i` checks for Claude connector discovery**

`curl -i`, run from a public network, tests the OAuth discovery documents that Claude requests for an MCP connector:

```bash
curl -i https://your-server.example.com/.well-known/oauth-protected-resource
curl -i https://your-server.example.com/.well-known/oauth-authorization-server
curl -i https://your-server.example.com/.well-known/openid-configuration
```

The first request fetches protected resource metadata and should return `200` with valid JSON. The other two fetch authorization server metadata. When the authorization server is on a different host than the MCP server, send the first request to the MCP server and the remaining two to the authorization server's issuer host.